**Q: After compaction my Claude API agent forgets what it was working on. The only thing I customized was `instructions`, set to "keep file paths". Related?**

A: Very likely. Compaction is the server-side step that summarizes a conversation and continues from the summary. A custom `instructions` string is not appended to the default summarization prompt; it replaces that prompt completely. With your setting, "keep file paths" is the entire summarization prompt, and whatever the default would have asked to retain is no longer being requested. Rewrite the string as a full summarization brief that preserves the task-critical state the default would have kept, and include the file-path request as one part of it.